**Q: What's the typical way people deploy an MCP client and server? I assumed the server always lives on some remote host.**

That assumption doesn't match the usual case. The most common Model Context Protocol (MCP) setup runs the MCP client and the MCP server on the same machine, and the two communicate through standard input/output.

As an example, your application server contains the MCP client, which is its access point to tools. A GitHub MCP server runs locally, and messages travel in both directions between client and server over standard input/output.

You aren't limited to this arrangement, though. MCP is transport agnostic, meaning client and server can use different communication methods, so connections over HTTP, WebSockets and various other network protocols are possible too.